An operations manager asks the company's document assistant about one numbered outage and gets a finance passage near the top. He wants passages that name the outage to come first.

BM25 (Best Match 25), a lexical search algorithm for RAG (retrieval-augmented generation) pipelines, ranks that way. It places sections containing the exact search term, such as an incident ID, higher than sections that are semantically related but lack the term.

The Claude Academy course "Claude with Amazon Bedrock" demonstrates this with "INC-2023-Q4-011". Semantic search, which matches on meaning, had returned the unrelated Financial Analysis section. The same query run through BM25 surfaced the Software Engineering and Cybersecurity sections, which actually discuss the incident. The manager's developers can add BM25 beside their semantic search and merge the results of both.